**An ordinary request that never leaves the channel**

Hana, a data engineer, asks Claude in a Slack channel to pull a public JSON file from a vendor's site. Claude says the host isn't allowed. The URL needs no login and opens in her browser, so she assumes something is faulty.

Claude Tag is working as designed. A channel session's outbound network access is deny-by-default. For requests that go through Agent Proxy, which decides what hosts they may reach, a host is reachable only when one of these allows it:

- A connector or an allowed domain that applies to the channel
- The network access setting of the environment the scope's sessions run on

Agent Proxy blocks anything else, including plain HTTP requests. Claude may report this as a host that isn't allowed, a blocked network request, or a page it can't fetch. Hana needs the vendor's host allowed through one of those routes, then tests in a new thread.